**Q: I'm a regular employee, not a manager or in HR. Is there anything in the Darwinbox MCP server for me?**

Yes. The Darwinbox listing in the Claude marketplace names several self-service tasks for employees. Through Darwinbox's MCP server, Claude can help you check balances, apply for leave or for work from home (WFH), regularize attendance, raise helpdesk tickets and pull payslips. Claude does this as you, with your own Darwinbox role permissions. When a request files something in Darwinbox, such as a leave application or a helpdesk ticket, Claude first shows you the details and asks you to confirm. What you can use also depends on the modules and tool visibility your organization has enabled for you.